# Design note: which host an MCP client talks to, and when

A client that implements authorization under the Model Context Protocol specification, version 2026-07-28, addresses two other parties in the example discovery flow. One is the MCP server, acting as the OAuth resource server. The other is a distinct authorization server, the party that hands out access tokens. Organizing the client by stage keeps each request pointed at the right one.

| Order | Stage | Counterpart |
|---|---|---|
| 1 | MCP request without a token, answered by HTTP 401 | MCP server |
| 2 | Fetch protected resource metadata | MCP server |
| 3 | Fetch authorization server metadata | Authorization server |
| 4 | OAuth 2.1 authorization flow and token request | Authorization server |
| 5 | MCP requests with the access token | MCP server |

The two metadata documents need separate handling. Protected resource metadata comes from the MCP server and says where the authorization server is. Authorization server metadata comes from the authorization server and describes its endpoints and capabilities. The second fetch depends on the first, because the client builds the second URL from what the first document contains.

Stage 2 branches internally. The client uses the `resource_metadata` URL from the `WWW-Authenticate` header when one is given, and otherwise probes well-known URIs on the MCP server. It also needs a defined exit for the case where neither route finds a document: abort, or rely on pre-configured values.

Stage 5 brings the client back to the host where it began. The request now includes the token that the authorization server issued, the MCP server responds, and MCP traffic continues with that valid token.